**Q: A colleague told me the LSEG plugin's `/research-equity` command examines recent trading using weekly bars over six months. Did she get that right?**

No, the recent price action step uses daily data over three months. The `/research-equity` command in the LSEG Financial Analytics Plugin calls the tool `tscc_historical_pricing_summaries` with these two settings:

```
interval: "P1D"
tenor: "3M"
```

From the result, the command extracts daily OHLCV data (open, high, low, close and volume), volume trends and recent momentum. The longer view comes from a different call earlier in the workflow: `qa_historical_equity_price` supplies one year of history for YTD return, 1Y return, 52-week range and beta.